A coding assistant inside a game studio's editor handles long chats. Most messages are small, such as renaming a variable, but a few ask for a tricky physics bug to be traced. Running everything at maximum diligence makes the small requests slow, and the developer fears that changing settings midway will discard the conversation's cached context.

Per-message effort on the Claude API fits this. Effort sets how many tokens the model spends on thinking, text and tool calls, and the per-message form varies it between user turns while keeping the cached prefix, the earlier part of the prompt held in the prompt cache.

He can leave routine turns at a lower level and raise effort only for the turns that need it. The feature has restrictions and rules on when a change takes effect, which he should check in Anthropic's per-message effort documentation. Settings that turn thinking off may not combine with it.